**If I raise an MCP security topic on GitHub or Discord, does the Security Interest Group fix it itself?**

Its role there is triage and routing. The Model Context Protocol (MCP) Security Interest Group receives security topics raised on Discord or GitHub and hands each one to the group that owns the area. Those owners include the Auth IG (the Authorization Interest Group), the Transports WG (Working Group), the Registry WG, the Tool Annotations IG and the SDK maintainers. A topic about OAuth token handling, for example, belongs to the Auth IG, while one about TLS certificates belongs to the Transports WG. Expect your topic to be vetted by the Security IG first, with validated work then continuing in the owning group.